In the repository of a subtitle-translation service sits a config file of hand-copied numbers: how many tokens per minute the organization and each of its workspaces may use on the Claude API. The job scheduler paces itself by that file. After the organization moved to a higher usage tier, the file went stale, and jobs crawled for a week at the old pace.

The Rate Limits API on Claude Platform removes the copying. It lets code read the current rate limits of the organization and of its workspaces, so the scheduler can fetch real values at startup.

The same API also sets workspace rate limits programmatically. A script could tighten the backlog workspace before a film premiere and loosen it afterward. Setting applies to workspaces, and those limits can't raise the organization's own. Per-workspace rate limit configuration is not available on Claude Platform on AWS.